"Frames not sending" is an entry in the common-issues table of the Zoom plugin's send-raw-data guide for the Zoom Meeting SDK on Windows. The guide names blocking inside an SDK callback as the cause and a separate thread as the solution. In its pattern, `onStartSend`, the callback that the SDK invokes when it is ready for video, launches a detached thread that does the sending:

```cpp
void onStartSend() override {
    std::thread([this]() { SendFrames(); }).detach();
}
```